# What the Vercel connector in Claude Tag is

Claude Tag lets people work with Claude in channels by mentioning `@Claude`. Its Vercel connector gives Claude a way to look into Vercel from those channels: wherever the connector is switched on, Claude can check the status of deployments and check logs. The ability follows the connector, so it is available in any channel where the connector is on.

Three properties define how the connection works.

**Whose identity it uses.** Claude reaches Vercel with a credential of its own. It does not borrow the credential of the person who asked the question or of any other person.

**What it talks to.** The connector makes calls to Vercel's HTTP API. Two other kinds of integration are easy to confuse with it, and it is neither of them. It is not an MCP server, and it is not a personal connector that a member has on claude.ai.

**Where the credential is applied.** The component that supplies the Vercel credential is the Agent Proxy. It injects the credential at the network boundary, which lies outside the sandbox.

Taken together, these properties describe what happens when someone in an enabled channel asks Claude whether a deployment succeeded. The request goes to Vercel's HTTP API, it is authenticated with Claude's own credential rather than the asker's, and that credential is added by the Agent Proxy at the network boundary.